Survey Builder, the survey plugin for Claude made by Jotform Inc., carries the developer tier "Verified" on its Claude marketplace listing. The tier concerns who made the plugin: Verified plugins come from developers whose identity Anthropic has verified. For Survey Builder, the developer named on the listing is Jotform Inc.